URL-mode elicitation is the kind of MCP server request that Claude Code uses for browser-based authentication. An `Elicitation` hook, which runs when an MCP server asks for user input mid-task, receives it with `"mode": "url"` and a `url` field holding the address:

```json
{
  "session_id": "abc123",
  "transcript_path": "/Users/.../.claude/projects/.../00893aaf-19fa-41d2-8238-13269b9b3ca0.jsonl",
  "cwd": "/Users/...",
  "hook_event_name": "Elicitation",
  "mcp_server_name": "my-mcp-server",
  "message": "Please authenticate",
  "mode": "url",
  "url": "https://auth.example.com/login"
}
```

If the hook returns `accept`, the dialog is skipped and the URL never opens.